**Briefing: the ALL Accor plugin in the Claude marketplace**

*What it is.* ALL Accor is a plugin for searching and booking hotels of the Accor group. It is listed in the Claude marketplace at claude.com/marketplace/plugins/all-accor, under the tagline "Search and book Accor hotels". The listing tells users to describe the experience they are looking for in the ALL Accor app using Claude.

*Coverage.* According to the listing, the plugin lets a traveler discover, compare and book a room among 5,700+ Accor hotels and residences. Those properties are in 110+ countries, and the listing describes their range as running "from smart economy to exceptional luxury".

*Brands.* The listing names thirteen Accor brands and sorts them by the kind of stay that each suits:

- A practical city break: ibis and ibis Styles.
- A comfortable stay: Novotel and Mercure.
- A lifestyle experience: Mama Shelter, JO&JOE, Tribe and 25hours.
- A luxury escape: Sofitel, Fairmont, Raffles, Orient Express and Banyan Tree.

*Tools.* A tool is a named operation that a plugin makes available to Claude. ALL Accor provides three of them:

```
search_best_hotel_rates
search_hotel_by_name
get_hotel_offers
```